The help desk at a dental group keeps getting tickets that say "I can't find this Claude feature," and the technician can't tell which ones a setting would solve. The group's Claude Enterprise organization has the HIPAA configuration applied to Claude Code (local mode) and Cowork (local mode).

Anthropic's Business Associate Agreement (BAA) tables for Claude Code and Cowork sort this out with three availability values:

- "Available": members can use the feature without any action from an Owner. A feature inside Cowork or the Code tab of Claude Desktop becomes available only after an Owner turns on Cowork or the Code tab.
- "Off until an Owner turns it on": the feature is off by default, and an Owner can enable it in Organization settings.
- "Not available": the feature is off, and no setting turns it on.

Availability says nothing about BAA coverage, which has its own column.